A head of analytics at a subscription business wants every question to her team's agent handled in the same order, from first read to final answer. Anthropic's warehouse skill skeleton, in the appendix of its June 3, 2026 article "How Anthropic enables self-service data analytics with Claude," offers a Quick Start Workflow that Claude is told to read first for every request. It has seven steps:

1. Check for red flags first: restricted/PII requests, gated domains and high-stakes asks needing extra validation.
2. Escalate out-of-scope requests instead of guessing.
3. Clarify the time period, segment and business decision.
4. Check for existing dashboards.
5. Identify the data source, preferring governed or aggregated tables.
6. Execute with required filters and adversarial review.
7. Deliver insights, showing methodology and differentiating observations from interpretations.